**Extraction confidence in the Prior Authorization Review skill**

Extraction confidence is a score that the Intake & Assessment subskill of the Prior Authorization Review skill (anthropics/healthcare repository) has Claude calculate while pulling clinical data out of a provider's documentation. Overall confidence is the average of the individual extraction confidence scores. When that average is below 60%, the skill tells Claude to warn the user about low confidence. The figure also appears in the step's summary line: "Clinical data extracted (Confidence: [X]%) - Found chief complaint, [count] key findings, [count] prior treatments".